During a late-night hackathon, a mobile developer keeps waiting on replies from his coding assistant and would gladly pay more for quicker answers until the demo. Claude Code offers an option for this called fast mode. Fast mode is a high-speed configuration for select Claude models that delivers lower-latency responses, meaning less waiting, at a higher cost per token. How he gets it depends on his plan. In Claude Code, fast mode can be used on consumption-based plans, and users on subscription plans can use it via usage credits. Because only select models support it, he should check Anthropic's docs for the supported models and pricing before turning to it.